**I assumed Ambiguous was a single chat app for talking to AI agents. Is that right?**

No, chat is only one piece of it. According to its Claude marketplace listing, Ambiguous is a workspace of 17 productivity apps, which the listing says were rebuilt from scratch so that work flows across them. The apps it names are Docs, Mail, Chat, Sheets, CRM and Calendar, followed by "and more," so those six are a sample of the 17 rather than the complete set. Ambiguous appears in the marketplace as a plugin that can be added to Claude, and it presents itself as a workspace for human-AI collaboration.